**How to find out why a Claude API request missed the prompt cache**

Cache diagnostics is a Claude API feature that Anthropic announced in public beta on May 13, 2026. It applies when a request misses the prompt cache, the mechanism that reuses prompt content from an earlier request, and it reports where the prompt departed from the previous turn. Using it takes two additions to a Messages request and one step of reading the result.

1. **Send the beta header.** Because cache diagnostics is in public beta, the request must include the `cache-diagnosis-2026-04-07` header. The date inside the header name, 2026-04-07, differs from the announcement date of May 13, 2026, so copy the header name exactly as written.

2. **Pass the diagnostics parameter.** Include `diagnostics.previous_message_id` on the Messages request. This is how a developer asks the API why the request missed the cache.

3. **Read `cache_miss_reason`.** The API reports this value, which shows whether the model, the system prompt, the tools, or the messages changed from the previous turn.

Once the reason is known, it tells the developer which part of the request to inspect. A reason that points to the system prompt directs attention to the system prompt sent in each of the two turns. One that points to the tools calls for comparing the tools on the two requests, and the same approach applies when the model or the messages are named.